**Approve** and **Deny** appear on a tool call's card in the console of a self-hosted Claude Managed Agents server when that call is waiting for you. You see the card on the session's page, which updates as the agent works. For as long as the call waits for you, the session's badge says **Idle**.